A quality technician sees a record that exists in only one export, yet the morning page doesn't list it as a fault. Was it missed?

It was probably checked and cleared. In the `morning-plant-pulse` skill of the Claude for Manufacturing plugin, class 6 is a genuine one-sided record. It appears only in a separate block headed **"Checked, nothing wrong"**, placed after the Data problems table, with no row number and no place in the count. Showing it in the table as well would still count it as a problem.

There is one exception. If the record has `contradicted_by` set, it goes in the numbered table and its count as *one-sided, contradicted by* the named record, and never in "Checked, nothing wrong."

A record's class comes from its own type and dates, never from a part number someone recognises.